"Fee basis" is a conditional line in the Data Note of the drift-analysis template that belongs to the portfolio-rebalance-review skill of Anthropic's Claude for Financial Advisors plugin. It is written only when the analysis includes a read that carries the analytics platform's own advisory-fee assumption. In that case it states what the assumption is and how it differs from the net-of-fees performance reported above it. In every other case the line is omitted.